The advisor strategy on the Claude Platform has a smaller model like Sonnet call a frontier model at key moments, such as evaluating work before it ships. The advisor tool lets a smaller model consult a frontier model only when it hits a wall. Most of the task runs on the smaller model, and the larger model is paid for only where its judgment is applied.